**No grace period when a profile first arrives**

A regional clinic's staff installed Claude Desktop before IT was ready. Samuel, the sole administrator, then pushed the first device-management profile and expected people to have hours before they needed to restart the app. They got no waiting time.

This matches a change to `relaunchEnforcementHours`, the managed configuration key for the waiting period before a relaunch is enforced. In Claude Desktop v3.1623.0 (2026-10-20), there was no waiting period when three conditions held together: the device-management profile set more than the app-behavior keys, it was first applying to an app that had started without a profile, and the app would run on that profile after restarting.

Samuel's rollout met all three conditions. For the remaining offices, he delivers the profile before staff first open Claude Desktop, or warns them that the restart will come without a delay.